`enforcement_status` summarizes in one value the open enforcement actions (restrictions or bans from Anthropic) on a Claude Platform user profile. It is `unrestricted` when the profile shows no open action, `restricted` when at least one action is open and none of them is a ban, and `banned` when a ban is open. The field appears alongside `enforcement_actions` on each user profile in a create, retrieve, update, or list response.